**Can I treat a successful `write` as "saved to memory"?**

Question: My orchestration marks a note as persisted once the tool result comes back clean. Claude Managed Agents, self-hosted sandbox, `read_write` memory store. Reasonable?

Answer: It isn't a safe signal. In this beta feature, `write` and `edit` change only the local copy, and the worker uploads the change later. If the same memory also changed in the store since the previous sync, the next sync overwrites the agent's file with the store's version. Deletions are exposed in the same way: when the agent removed the file but the store's memory changed, the worker writes the store's version back. Either way the agent's work is lost even though the tool call succeeded, and only a warning in the worker's log records it.